Consider a developer who reaches Claude through Microsoft Foundry, a cloud platform that Anthropic operates. Relying on an inbox would be a mistake, because Anthropic's retirement emails are addressed to customers with active deployments of the model on the Claude API. Anyone on a cloud platform is advised to look up the dates that apply there. Each retirement is announced in advance, with a minimum of 60 days' notice when the model was publicly released, and the place it is announced is Anthropic's model deprecations page.